# How to Split or Move Documentation in the Zoom Plugin

These steps apply the rules in CONTRIBUTING.md for the Zoom plugin, the partner-built Claude plugin at `partner-built/zoom-plugin` in anthropics/knowledge-work-plugins. They suit a case where a skill's entry file, `SKILL.md`, has grown too long or a document needs a new name.

1. **Move detail into `references/`.** `SKILL.md` is to be kept under 500 lines. Place the new file no deeper than 3 directory levels, following the pattern `skill/references/file.md`.
2. **Link the new file.** Each new `.md` file should be linked from at least one parent, index or `SKILL.md` file, so that a parent navigation file can reach it.
3. **Write a real markdown link.** The linking rules, which the guide marks as required, call for real links to local docs. A reference in backticks is to be avoided if you want it counted in relationship graphs.
4. **Use repository-relative paths.** A machine-local absolute path such as `/home/your-user/...` must never be committed, and neither may a machine-specific endpoint.
5. **Check any credentials in the examples.** They should refer to `.env` keys instead of hardcoded values.
6. **Repair what the move broke.** After moving or renaming docs, update the cross-links from the relevant parent `SKILL.md` files. Any refactor or version update also calls for removing dead links and stale product claims.
7. **Record the change.** Deprecations and renames are tracked explicitly so that future updates remain migration-safe.